A ski-rental kiosk streams gear advice from Claude Opus 4.6 with adaptive thinking. Every reply begins with a summary of Claude's reasoning, which the kiosk code receives and throws away before showing the answer.

That text arrives because `thinking.display` defaults to `"summarized"` on Claude Opus 4.6, Claude Sonnet 4.6, Claude Opus 4.5 and Claude Haiku 4.5. Setting it to `"omitted"` keeps thinking text out of the response:

```json
{"thinking": {"type": "adaptive", "display": "omitted"}}
```

The thinking blocks come back empty, and a stream sends no thinking text, so the answer starts sooner. Claude generates the same content and the billing is unchanged. On Claude Opus 4.5 and Claude Haiku 4.5, which reject `"adaptive"`, `display` goes with `"enabled"` and its required `budget_tokens`. Pairing `display` with `"disabled"` returns a 400 error.